The model, token limit and messages of a batched Claude request look familiar in Go, which makes it easy to reach for the wrong struct. Fields such as `Model`, `MaxTokens` and `Messages` go in a batch-specific type, not in `anthropic.MessageNewParams`.

```go
params := anthropic.MessageBatchNewParamsRequestParams{
    Model:     "claude-opus-5-6",
    MaxTokens: 16000,
    Messages: []anthropic.MessageParam{
        anthropic.NewUserMessage(anthropic.NewTextBlock("Explain tidal energy")),
    },
}
requests := []anthropic.MessageBatchNewParamsRequest{{CustomID: "energy-1", Params: params}}
batch, err := client.Messages.Batches.New(ctx, anthropic.MessageBatchNewParams{Requests: requests})
```

The Message Batches API in the Go SDK calls that type `anthropic.MessageBatchNewParamsRequestParams`.